**Q: The Zoom plugin's contact-center/web skill is something I invoke myself, like the plugin's `/start` workflow, right?**

No. In the partner-built Zoom plugin from Anthropic's knowledge-work-plugins repository, the `contact-center/web` skill, which covers the Zoom Contact Center SDK for Web, is marked as not user-invocable. Its frontmatter sets that flag and lists six trigger phrases:

```yaml
user-invocable: false
triggers:
  - "contact center web"
  - "zcc web sdk"
  - "getengagementcontext web"
  - "onengagementcontextchange"
  - "contact center smart embed"
  - "zcc-init-config-request"
```

`/start` is a different thing: it is one of the plugin's explicit slash workflows, and it takes a Zoom app idea and routes you to the right product and build path.